**Self-test: reading the state files of a Claude agent**

A Claude agent working across multiple context windows left these two files. Answer each question before reading the reply.

```json
{
  "tests": [
    { "id": 1, "name": "authentication_flow", "status": "passing" },
    { "id": 2, "name": "user_management", "status": "failing" },
    { "id": 3, "name": "api_endpoints", "status": "not_started" }
  ],
  "total": 200,
  "passing": 150,
  "failing": 25,
  "not_started": 25
}
```

```text
// Progress notes (progress.txt)
Session 3 progress:
- Fixed authentication token validation
- Updated user model to handle edge cases
- Next: investigate user_management test failures (test #2)
- Note: Do not remove tests as this could lead to missing functionality
```

**1. Which fields describe a single test in `tests.json`?** Three: `id`, `name`, and `status`. Summary counts follow the list, with 150 passing, 25 failing, and 25 not started out of 200.

**2. What should the next session work on?** The "Next:" line points to test #2, `user_management`, whose status in the JSON is `failing`.

**3. Why is one file JSON and the other plain text?** Test results and task status are structured information, and a structured format makes the schema requirements explicit to Claude. General progress and context suit freeform notes.

**4. When should the tests have been written?** Before the work started. Creating tests up front and tracking them in a structured file improves Claude's long-term ability to iterate.

**5. What is the "Note:" line for?** It repeats part of a reminder that belongs in the prompt: "It is unacceptable to remove or edit tests because this could lead to missing or buggy functionality." The note mentions only removal, while the prompt's reminder covers edits too.